A developer at an accounting software firm wants the app to hand customers finished spreadsheets, slide decks and printable reports, and she would like worked examples she can run before writing her own code. The Skills cookbook in the GitHub repository anthropics/claude-cookbooks, found in its `skills/` directory, fits that need. It is a Jupyter notebook cookbook that demonstrates Claude's Skills feature for document generation, covering Excel, PowerPoint and PDF. Skills are organized packages of instructions, executable code and resources that give Claude specialized capabilities for specific tasks. The cookbook's CLAUDE.md says it is designed for developers learning to integrate Skills into their applications, which describes her situation. She can open the notebooks, run their cells and see how Claude produces each kind of document.